**How far Claude Tag can see in Slack, and why it matters for PHI**

Claude Tag is the Claude app that works in Slack channels. Anthropic's Business Associate Agreement (BAA) does not cover it. A healthcare organization can still use it for work that involves no protected health information (PHI), provided the configuration keeps PHI from ever entering a channel, direct message, or connected tool that Claude can read. Meeting that condition starts with knowing where Claude's view of Slack ends.

In a Slack workspace connected to a Claude organization, Claude has the same visibility as a workspace member. It reads and posts in the channels it has been added to. A private channel becomes readable only once someone inside that channel invites Claude, and private channels are never part of its searches.

Public channels work differently. Claude can run a keyword search across all of them, including those it was never added to. There is no admin setting that switches this search off, although an Owner can narrow it to the channels Claude is in.

A Slack Connect channel, which the workspace shares with another company, is a further case. Claude replies there only if an Owner or a Claude Tag admin of the Claude organization has turned it on, and even then its access is limited.

The practical rule for a healthcare organization follows from the search behavior. The set of channels that must be free of PHI is larger than the set where Claude answers. It includes every public channel in the connected workspace, since keyword search reaches them all by default, plus each private channel that Claude has been invited to.